**Questions and answers: the first moves in a Claude model × effort search**

These answers apply when a team has an eval and wants to lower the cost of a Claude-powered app at equal or better quality. The search space is a grid with model tiers as rows and effort notches (low to high) as columns, and a staircase walk probes a few of its cells against a quality floor.

*What happens before any grid cell is run?*
A round-0 diagnostic comes first. It collects three signals about the workload: the share of tokens that are output, the number of turns per task, and how sensitive the task is to effort.

*Does the diagnostic need new runs?*
Only for one signal. The baseline has already been run several times to establish the noise bar, and those transcripts reveal output-token share and turns per task. Measuring effort sensitivity takes one or two cheap cells on the old model at a different effort.

*Can the diagnostic tell me to start at a cheaper tier?*
No. Its result governs where repeat runs are spent. The entry point of the walk does not depend on it.

*Where does the walk start?*
It starts at low effort on the highest new-generation tier whose cost is plausible, which is the top-left corner of the grid.

*Why not begin with the smallest model at low effort?*
The bottom-left corner is ambiguous after a fail. Two uphill directions remain, a higher tier or a higher effort, and nothing short of probing both shows which to take. From the top-left corner a pass prunes one way and a fail prunes the other, and no other corner has that property.